**Reserved header names in Inference hooks**

Reserved names are the header names that custom request headers in Claude Enterprise Inference hooks must not collide with. Custom headers are the static ones sent to the AI security server with each verdict request. The reserved groups are:

* request-framing headers such as `Content-*` and `Host`
* proxy and cookie headers
* client-address headers such as `X-Forwarded-*`
* the `webhook-*` signature headers
* the `X-Anthropic-*` prefix

A permitted name also has to consist of standard HTTP token characters, using `-` rather than `_`. Values are restricted to printable ASCII.